**I'm new to this kind of product. What parts make up Skillfully's job simulation platform?**

Skillfully's platform, which uses Claude to create realistic job simulations for hiring, rests on two core components, as Anthropic's case study describes them. The first is a backend for designing and deploying simulations, and those simulations are customizable. The second is an assessment engine, which evaluates how a candidate behaves and turns that into objective proficiency scores. One component produces the scenario the candidate works through, and the other measures performance within it. Together they let a job seeker demonstrate capabilities rather than only describe them.